Drivers for a catering company pass through a tunnel on the way to the venue, and the van's tablet loses contact with the agent that is reworking the delivery order. The current fix in the Rust app is to wait for signal and ask the whole question again.

Claude Managed Agents (beta) has a better recovery for a dropped SSE (server-sent events) stream, a pattern named lossless stream reconnect. With `events` being `client.beta().sessions().events()`, it has three steps:

1. Open the stream again with `events.stream(&session.id).await?`.
2. Read the session's history with `events.list(&session.id).auto_pager()`.
3. Skip every event ID the app has already handled.

The history step matters because a newly opened stream delivers only later events. The same recovery applies whether the stream simply ended mid-turn or `try_next()` failed.